Getting a schema-conforming tool call from Claude Fable 5.2, which returns a 400 error for forced tool choice, takes three pieces: `auto` as the `tool_choice`, an instruction that names the tool, and `strict: true` on its definition. The last piece is strict tool use. If valid JSON was the sole aim on Claude Fable 5, JSON outputs do the job instead. Customer-managed encryption keys rule out both on Claude Fable 5.2 and Claude Mythos 5.2, so those organizations send neither `strict: true` nor `output_config.format`, rely on `auto` plus the instruction, and check tool inputs and outputs themselves.